# How a browser answers a question that the Claude Agent SDK asks on the server

The Claude Agent SDK runs an agent by spawning the Claude CLI as a subprocess. The TypeScript `query()` function and its `canUseTool` callback, which intercepts tool calls, therefore execute on the server. A person choosing between options in a web page is somewhere else, so the two sides need a channel between them. Anthropic's AskUserQuestion HTML previews demo, a branding assistant with a Node.js server and a React client, uses a WebSocket for that channel.

A run starts in the browser, which sends the prompt over the WebSocket. The server passes it to `query()` and begins streaming. Three options shape tool behavior in that call:

```ts
permissionMode: "plan",
tools: ["AskUserQuestion"],
toolConfig: { askUserQuestion: { previewFormat: "html" } }
```

`AskUserQuestion` is the tool through which Claude puts clarifying questions to the user. When Claude calls it, `canUseTool` fires and receives the questions. Because `previewFormat` is `"html"`, an option's HTML fragment is found at `questions[].options[].preview`. Without that setting, options carry only `label` and `description`.

At this point the server has a question and no answer. It forwards the question to the browser, keeps the resolver of a promise in a `Map`, and awaits that promise inside `canUseTool`. The SDK does not move on while the callback is pending. Once the browser's reply comes back, the server resolves the promise and the callback returns this shape:

```ts
{ behavior: "allow", updatedInput: { questions, answers } }
```

The user's choice travels in `updatedInput.answers`, and the SDK continues the run from there.